**I already sell on Squarespace. What would the Squarespace plugin for Claude do for a store like mine?**

For existing sellers, the Squarespace plugin for Claude offers three kinds of store work. You can see your latest orders, you can add and update products, and you can keep your customer contacts up to date. All three happen in the same Claude conversation, so a request to look at recent orders can be followed by a product change or a contact update. The plugin is listed in the Claude marketplace, and it also helps with finding a name and a domain for a new idea.